Gluing JSON strings together by hand is how the Java backend of a bike-rental company has been asking Claude for route suggestions, and one stray quotation mark in a rider's question breaks the request.

The Anthropic Java SDK replaces the string building with a typed builder for the Messages API. `MessageCreateParams.builder()` starts the request, `.model(...)` takes a model constant, `.maxTokens(...)` takes the token limit, `.addUserMessage(...)` adds the user's turn, and `.build()` completes it. Passing the result to `client.messages().create(params)` sends it and returns a `Message`.

```java
var client = AnthropicOkHttpClient.fromEnv();

var params = MessageCreateParams.builder()
    .model(Model.CLAUDE_OPUS_5_6)
    .maxTokens(1000)
    .addUserMessage("Suggest a flat one-hour ride for a family with kids.")
    .build();

Message message = client.messages().create(params);
```

`Model.CLAUDE_OPUS_5_6` is the Java constant for `claude-opus-5-6`. `Message`, `MessageCreateParams` and `Model` are imported from `com.anthropic.models.messages`.